**Q: What's the Plan agent in Claude Code? I set `CLAUDE_CODE_SUBAGENT_MODEL` and figured that alone would switch its model.**

Plan is a built-in subagent that Claude can use during plan mode to design an implementation plan. Its tools include Bash and MCP tools, while Edit, Write and NotebookEdit are excluded.

Setting the variable alone isn't enough to change its model. Plan inherits its model from the parent conversation unless you do two things: set `CLAUDE_CODE_SUBAGENT_MODEL` and also force that model onto every subagent. With only the first step done, Plan keeps using the model your parent conversation runs.